**Troubleshooting: a Claude app eval stalls on one case and never finishes**

*Symptom.* An eval runner, the script that runs a Claude-powered app over test cases and grades the results, stops making progress. One streaming request stays open, and the inactivity timer never fires.

*Cause.* A hung streaming connection can keep emitting keepalives indefinitely. Any timer that watches for silence sees activity and keeps waiting. If concurrency is bounded with something like Python's `asyncio.Semaphore` set near the account's rate limit, the hung case goes on holding its slot, which works against the purpose of running cases concurrently: a full pass in minutes rather than hours, fast enough to iterate on.

*Fix.* Give every case a hard wall-clock ceiling on total time, independent of whether the stream appears alive. Only that kind of limit reliably reclaims the slot. When it fires, fail the case and record it as a timeout. Do not record a zero.

*Why the label matters.* Each failed attempt should carry one of four failure classes: refusal, harness-or-serving error, timeout, or genuine failure. A score column alone cannot distinguish zeros with different causes, and those causes call for different handling.

*What the fix does not do.* The ceiling frees the concurrency slot and stops further retries for that case. It cannot abort the underlying request, so the timed-out call may continue running in the background after the runner has moved on.

*Protecting other work.* A stalled run that gets killed should not cost the cases that already finished. Write each result row as its case completes instead of saving them all at the end.